# Sessions in Claude for Government

A session is the record of one sign-in. Claude for Government creates one every time a user signs in, whether in a web browser or in one of the Claude applications. Anyone with a Claude for Government account can open the **Sessions** tab in the web portal, see their own active sessions there, and sign out of any of them remotely.

## Reading the list

Every row stands for a single active sign-in and gives three details: the kind of application the session is for, how it was established, and when it started. The row for the session in use at that moment carries the label **this session**.

## How sessions are established

The ways a session can be established include these three:

- **Single sign-on.** The user authenticated through the agency's identity provider.
- **Device pairing.** A sign-in that began in a Claude application was approved in a browser, which linked that application to the account.
- **Email link.** A one-time link was sent to the user's inbox and followed. This method is open only to Primary Owners and tenant administrators.

## What the list leaves out

The Sessions tab shows no IP addresses, locations, device names or browser details. With what it does show, a user can separate a browser session from an application session and see the start time of each. Two browser sessions, however, cannot be told apart by the device they run on.